Showing a block of code or a document while Claude is still generating it as a tool parameter calls for fine-grained tool streaming, which removes the server-side buffering and JSON validation of tool input. A client doing so should expect that fragments can be partial or invalid JSON. As for where to send such requests on Claude Platform, the feature's support listing names one API, marked Available and covering all models: the Messages API.